# Adaptive thinking by model family: Fable, Mythos, Opus, Sonnet, Haiku

With adaptive thinking, Claude decides on each request whether to reason before answering and for how long. One way to learn where the feature runs is to start from a full roster and then see how each model family fares elsewhere.

Claude Models on Google Cloud (Google managed) makes a good roster. It offers adaptive thinking through the Messages API on 17 models:

| Family | Count | Versions |
| --- | --- | --- |
| Claude Fable | 3 | 5.2, 5.1, 5 |
| Claude Mythos | 3 | 5.2, 5.1, 5 |
| Claude Opus | 6 | 5.6, 5.5, 5, 4.8, 4.7, 4.6 |
| Claude Sonnet | 4 | 5.6, 5.5, 5, 4.6 |
| Claude Haiku | 1 | 5.5 |

Microsoft Foundry has two hosting options, hosted on Anthropic and hosted on Azure, and the families split differently across them.

**Fable and Mythos.** Versions 5.2, 5.1, and 5 of both families get adaptive thinking on Foundry through the Messages API on the Anthropic-hosted option. Microsoft Foundry (hosted on Azure) names no Fable model and no Mythos model.

**Sonnet.** Claude Sonnet 5.6, Claude Sonnet 5.5, and Claude Sonnet 5 are listed on all three platforms: Google managed, Anthropic-hosted Foundry, and Azure-hosted Foundry. Claude Sonnet 4.6 is the exception. It appears on the first two and is missing from the Azure-hosted option.

**Haiku.** The family has a single entry for adaptive thinking, Claude Haiku 5.5, and no earlier Haiku version is listed. That one model is offered through the Messages API on Google managed and on both Foundry hosting options.